**Two deploy jobs fired together, each creating an organization webhook endpoint with its own unique URL, and one came back 409. Did I misconfigure something?**

Probably not. The organization webhooks API (beta, under `/v1/organizations/webhooks` on the Claude API) answers `409` when another request changed your organization's endpoints at the same time as yours. Your two jobs fit that description even though they targeted different addresses. The remedy is to retry the request that failed. Before retrying blindly, remember that `409` has one other meaning here: the request would make two enabled organization webhook endpoints share a URL. Repeating the same request doesn't resolve that conflict, so if the retry keeps failing, list your endpoints and compare their URLs.